**Claude Desktop finds a managed profile it cannot read**

A configuration profile for Claude for Government can reach a device and be noticed by Claude Desktop while none of its values are readable to the app. To learn what went wrong, export a diagnostic report and open `managed-config.txt` in the saved `.zip` file, where unparsed items appear under `Parse errors`. Fix the profile accordingly and deploy it again. In the report or in `main.log`, this condition reads "Managed configuration is invalid; local settings are disabled until it is fixed".